**An empty reasoning pane on Opus 4.7**

Students using Arjun's math-practice app liked a side pane that showed how the model was reasoning. When he switched the app to Opus 4.7, the pane went blank, although the answers still arrived.

The cause was Opus 4.7's default thinking display behavior, `"omitted"`, under which the app received no thinking text. Version 0.1.65 of the Claude Agent SDK for Python added a `display` field to the `ThinkingConfig` types, the types that configure thinking. The SDK forwards the field to the CLI as `--thinking-display`. It let callers override Opus 4.7's `"omitted"` default and receive summarized thinking text.

Arjun upgraded to 0.1.65 and set `display` in his thinking configuration. He also relabeled the pane as a summary, since summarized thinking text is what the override provides.